**Ten headings for documenting a command outside its file**

Users of a Claude Code slash command need to know how to install it, call it, pass arguments, configure it and fix problems, and where to contribute or get support. A companion README answers those questions after a short description, under these headings:

```markdown
## Installation
## Usage
## Arguments
## Examples
## Configuration
## Requirements
## Troubleshooting
## Contributing
## License
## Support
```

The recommendation that commands should have such a file, and the outline itself, come from the command-development skill in the plugin-dev plugin.